# Design note: Block requests that mint new credentials in Claude Tag

An admin who connects a Google Cloud identity through Claude Tag's **Federated agent access** page can select **Block requests that mint new credentials**. The block is a safeguard layered on top of IAM and doesn't replace it.

**What it refuses.** Requests such as those that create keys, tokens, or other credentials fail with HTTP 403 and the reason "request blocked: this credential has restrict_credential_minting set, so Google's credential-minting endpoints are refused". If the call was unnecessary, the configuration can stay as it is.

The block also refuses a `POST` labeled as a form, with a reason beginning "request blocked: this credential has restrict_credential_minting set, so a POST with a form body is refused". The first command below is labeled as a form, and the second isn't:

```bash
curl -d '{}' "$URL"
curl -H "Content-Type: application/json" -d '{}' "$URL"
```

The fix is to have Claude send the body as JSON with that header, or with the body's real content type.

**Reshaping a needed call.** Some refused requests neither create nor read credentials, and don't change who has access. For these, ask Claude for a form the block allows, such as REST rather than gRPC, or separate calls rather than a batch.

**Turning it off.** Any other refused call that Claude needs requires dropping the block. Review the identity's IAM permissions before doing so. The setting is chosen at connection time, so the procedure is to click **Remove** in the identity's row of the **Cloud roles** table and connect the identity again with the checkbox cleared.